An interactive, AI-powered reader for the Mushaf, the Quran in its written form, is available as part of a plugin in the Claude marketplace. The feature appears in the listing as "an interactive AI-powered Mushaf reader." It belongs to Quran.ai, which the same listing presents as the official quran.com AI study companion from Quran Foundation (quran.org).